No per-item ID is involved in managing a Claude Tag bundle's plugins or repositories with the Anthropic Python SDK: the bundle's `bundle_id` is the only identifier in the call. Code that looks for a way to create, list or delete them will find no such method. Reading goes through `retrieve(bundle_id)` and changing goes through `update(bundle_id, **params)`, which are the only two methods on the beta sub-resources `bundles.plugins` and `bundles.repositories` under `client.beta.organization.claude_tag`.

```python
# client is the SDK client; params holds the request parameters
claude_tag = client.beta.organization.claude_tag
repos = claude_tag.bundles.repositories.retrieve(bundle_id)
plugins = claude_tag.bundles.plugins.update(bundle_id, **params)
```